**The Agent SDK Dev Plugin**

Agent SDK Dev, also titled the Claude Agent SDK Development Plugin, is a plugin listed on the Claude plugin marketplace. It is a development kit for developers who build applications with the Claude Agent SDK, and it supports two languages, TypeScript and Python. Its marketplace listing showed 66,631 installs.

The plugin is described as covering the whole lifecycle of Agent SDK development. That lifecycle begins with project scaffolding, meaning the creation of the initial files and setup for a new project, and it extends to verification of the application against best practices. A different feature of the plugin serves each of these two ends.

Scaffolding is the job of an interactive project creation command, `/new-sdk-app`. The command guides the developer through setup and does several things along the way. It installs the latest version of the SDK automatically, it configures environment files, and it creates working examples tailored to the developer's use case. A new project therefore begins with the SDK installed and example code already present.

Verification is the job of the plugin's verification agents, which examine an Agent SDK application once it has been developed. Four broad concerns define what they look at: whether the application follows correct SDK usage patterns, whether it is type safe, whether it follows security practices, and whether its documentation is complete.